**Q: Since my Developer API key works in several workspaces, a batch I create with it is shared across all of them, correct?**

Not correct. The key's reach and the request's location are separate things in a Claude Console organization. A Developer API key, the credential that calls Claude, can work in one workspace or several. Each individual request, though, runs in one workspace, and the files and batches that the request creates stay in that workspace.

Suppose your key can call Claude in workspaces named "research" and "support." A request that runs in "research" and creates a batch leaves that batch in "research." The key's ability to call Claude in "support" does not place the batch there as well.